`anthropic` is the crate name of the Claude Rust SDK on crates.io. Install it with Cargo:

```bash
cargo add anthropic
```

The SDK launched in public beta on December 16, 2026, for calling the Claude API from Rust. It offers typed requests and responses, streaming, structured outputs, retries, pagination, and OpenTelemetry tracing. Until version 1.0, a minor release can include breaking changes.